`tls handshake failed` and `refused inner TLS handshake` are messages logged by the proxy (`mcp-proxy`) of a Claude Enterprise MCP tunnel. The proxy writes one or the other when the TLS handshake between Anthropic and the proxy fails. That handshake is the second point of failure to check for a failed request, after the tunnel client's connection to Anthropic.